`mcp dev`, the command for testing a server built with the Python MCP (Model Context Protocol) SDK, now starts version 2 of the MCP Inspector. Version 2 needs Node.js 22.19 or later. Screenshots and videos that show version 1 of this browser-based debugging tool differ from what the command opens today.

```bash
mcp dev mcp_server.py
```